A 50% drop in the time from idea through pull request is the headline result of Anthropic's Claude Enterprise case study on the healthcare company League. The case study reports that cycle times across the product organization fell by half over four months. That period is counted from a March event in which teams tried to take backlog problems to production in 48 hours, which League called the Accelatron.